**Cloud Identity as a broker for in-app Google sign-in**

Cloud Identity can act as a broker between Google and an organization's own identity provider (IdP) for in-app Google sign-in in Claude Desktop on 3P. The broker is needed because this sign-in always opens Google's authorization endpoint: Google Cloud's Agent Platform (formerly Vertex AI) accepts only access tokens that Google issued. Once an administrator configures Cloud Identity this way, users authenticate with Microsoft Entra ID, Okta, Ping, or an in-house SAML IdP instead of a Google password.